A nightly inventory-report agent was still stopped in the morning, waiting on a single tool call. The developer's quick fix is a script that says yes to every pending request.

In Claude Managed Agents (beta), a session paused for tool approval waits indefinitely. An unattended session therefore needs a client that answers paused calls or interrupts the session, and an alert on idle sessions is a recommended companion to the `auto` policy, under which the server may pause a call. Sessions with async tools behave differently: a call waiting for approval doesn't stop the agent's other work.

The yes-to-everything script defeats the purpose of pausing. A client that allows each call without showing it to a person is the same as the `always_allow` permission policy, which runs calls with no approval. The client should show each paused call to someone for review before allowing it.